# Troubleshooting: `hook failed` notices from a Claude Code plugin

**Symptom.** A plugin's hooks load in Claude Code, but the transcript shows a `<hook name> hook failed` notice or a line containing `hook error: Failed with non-blocking status code:`.

**First step.** Read the stderr, the error output of the hook's command. Claude Code prints it under the `hook failed` notice or after the `non-blocking status code:` text. Three errors have a known fix.

**`/bin/sh: node: command not found`.** The shell could not find Node.js. Install Node.js, or add it to the `PATH` of the terminal that you start `claude` from.

**The plugin's path stops at a space.** The hook's shell-form command uses `${CLAUDE_PLUGIN_ROOT}`, the variable for paths inside the plugin, without quotes. Put double quotes around the variable, or switch the hook to exec form. To locate the unquoted use, validate the plugin's directory from your shell and look for the quoting warning:

```shell
claude plugin validate <plugin-directory>
```

**`Failed to run: Plugin directory does not exist: <path>`.** The directory from which your session loaded the plugin's hooks is no longer on disk, so the hook did not run. At the Claude Code prompt, enter:

```text
/reload-plugins
```

Do this before anything else, even when the message tells you to reinstall. The reload picks up the hooks from the plugin's current directory.

**Any other error.** When the stderr matches none of these three, turn on debug logging and capture the full stderr that way.